# Deleting a user profile in the Claude API

The Claude API has one operation for removing a user profile, called Delete User Profile. It is an HTTP `DELETE` request to this path:

```
DELETE /v1/user_profiles/{user_profile_id}
```

Each call removes one profile, the one named in the path. A typical occasion is an end customer closing their account. Order matters here: the application should stop sending the profile's ID first and delete the profile afterwards.

## What the request carries

The path parameter `user_profile_id` is a string. It holds the ID of the profile to delete, and such IDs begin with the prefix `uprof_`, as in `uprof_011CZkZCu8hGbp5mYRQgUmz9`. Substituting that value gives the path `/v1/user_profiles/uprof_011CZkZCu8hGbp5mYRQgUmz9`.

Two headers are defined for the endpoint. Both are strings and both are optional:

| Header | Type | Required |
|---|---|---|
| `anthropic-version` | string | No |
| `anthropic-workspace-id` | string | No |

## What comes back

The endpoint answers with an object named `DeletedUserProfile`. It has three fields: `type`, `user_profile_id` and `id`. The first names the kind of object, and the other two identify the profile that was removed. Of those two, `id` is deprecated, so code that needs the identifier reads `user_profile_id`.